**One catalog, two schemas to review**

A plant nursery turns supplier emails into catalog entries of a fixed JSON shape, and it also lets Claude call a restocking function whose arguments must follow a schema. The developer planning a move from Claude Sonnet 5.5 to Claude Sonnet 5.6 wonders whether only the first schema needs attention.

Both do. The first uses structured outputs and the second uses strict tool use, and Claude Sonnet 5.6 changes two things for each feature.

On the request side, most keywords that aren't part of JSON Schema return a 400 error. A keyword such as `nullable` has to be removed or replaced, even if Claude Sonnet 5.5 accepts it.

On the response side, a rare output that doesn't match the schema can end with the new stop reason `schema_enforcement_failed`. Amazon Bedrock returns an error in that case instead.